**Conditions attached to the `environment_variable` vault type**

The `environment_variable` type is the Claude Managed Agents vault credential for clients that authenticate through an env var: CLIs, SDKs, and direct `curl` calls made from the `bash` tool in the sandbox. Three limits apply:

- The client has to send the secret verbatim in its request.
- Substitution of the real value covers request headers and the body only, so a secret in the URL path is never substituted.
- Self-hosted sandboxes do not support this credential type yet.